**Page2AI always gives back the whole page, right? No way to narrow it?**

That's not the case. The Page2AI plugin, which turns a public web page URL into Markdown for LLM context, also accepts a query alongside the URL. When you pass a query, Page2AI returns only the sections of the page that match it, rather than the complete converted document. On a long reference page, for example, you could supply the URL together with a query naming the topic you care about, and the output would be limited to the sections matching that query.